**What value removes the cap on simultaneous tool calls in `EnvironmentWorker`? Python and Go especially.**

Use `None` for `max_concurrent_calls` in Python, `-1` for `MaxConcurrentCalls` in Go, and `null` for `maxConcurrentCalls` in TypeScript. The option sets how many tool calls of one session a self-hosted worker for Claude Managed Agents (beta) may run at the same time.

Its default is 1, which is why an unconfigured worker executes a session's calls one after another. Once you go higher, calls that come from different session threads run concurrently. Check your tools before making the change: they must be safe to call concurrently. A custom tool that updates shared state, for instance, could be invoked from two threads at once.